# Design note: how the local Microsoft 365 connector treats sensitivity labels

An administrator can give Claude Desktop's local Microsoft 365 connector a list of Microsoft Purview sensitivity labels. The connector then looks at an item's label before it hands the item to Claude or changes it, and blocks the request when the label is on the list.

**Checked content.** Three groups are covered:

* Word, Excel, PowerPoint, PDF, and MP4 files in SharePoint and OneDrive. The file extension determines the type.
* Outlook email, drafts included. Blocking a message blocks its attachments with it.
* Word, Excel, PowerPoint, and PDF attachments that bear a listed label of their own, even on an email that doesn't. The older `.doc`, `.xls`, and `.ppt` formats are an exception: such attachments aren't examined for their own label.

**Wider effects of having a list.** Setting any list changes more than the handling of listed labels. Every OneNote, Loop, and Whiteboard item becomes blocked. An item that the connector checks but whose label it can't read, such as a password-encrypted file, is blocked as well. File searches and whole-mailbox searches return results without text excerpts.

**A rule that needs no list.** The connector never overwrites a Word, Excel, PowerPoint, PDF, or MP4 file that Microsoft reports as labeled, because replacing the content could remove the label. This applies with a list or without one.

| Request | No list set | List set |
| - | - | - |
| Read a OneDrive PDF whose label is on the list | Not blocked by label | Blocked |
| Read a Loop item | Not blocked by label | Blocked |
| Overwrite a labeled Excel file | Refused | Refused |

Not every file type or surface is covered, so the list doesn't replace an organization's own access controls.